**Several passages under one title**

*My retriever pulls three paragraphs out of the same guide. Right now I glue them together with newlines. Is there a neater way that keeps them individually citable by Claude without repeating the URL?*

Yes. In the Claude Messages API, use a single `search_result` block with one `source` and one `title`, list each paragraph as its own text object in `content`, and enable citations:

```json
{
  "type": "search_result",
  "source": "https://docs.company.com/guide",
  "title": "User Guide",
  "content": [
    {"type": "text", "text": "Sign up for an account."},
    {"type": "text", "text": "Generate an API key from the dashboard."},
    {"type": "text", "text": "Initialize the client with your API key."}
  ],
  "citations": {"enabled": true}
}
```

Every citation of this result carries the shared source and title, while `start_block_index` and `end_block_index` say which text blocks it covers. Newlines inside one string create no boundaries, because the text block is the minimal citable unit.